Complexity, cost, scalability and team familiarity are the four dimensions on which each alternative is judged in an Architecture Decision Record (ADR) produced with Anthropic's Engineering plugin. They form a table in which complexity is marked Low/Med/High:

```markdown
| Dimension | Assessment |
|---|---|
| Complexity | [Low/Med/High] |
| Cost | [Assessment] |
| Scalability | [Assessment] |
| Team familiarity | [Assessment] |
```

A list of pros and a list of cons come after the table, and all options share this layout. It appears under the Options Considered heading in the template of the `/architecture` skill, in the anthropics/knowledge-work-plugins repository.